**Development Partner Program**

The Development Partner Program is a way for an organization to give Anthropic materials that it may use to train its models. Joining requires an explicit opt-in, which an organization admin can make on behalf of the organization. For commercial Claude Code customers, it is one exception to the rule that their code and prompts are not trained on. The program is limited to Anthropic's first-party API, and users of Amazon Bedrock or Google Cloud's Agent Platform cannot take part.